**Q: We're scoring AI-generated lessons with the k12-teacher-skills rubrics. What does a lesson need in order to count as demanding critical thinking?**

It needs at least one task or prompt that asks students to do more than produce a correct answer. The "critical thinking demanded" check in Anthropic's k12-teacher-skills rubrics names three kinds of work: students must explain reasoning, evaluate a strategy, or connect representations. Materials in which every item only calls for a right answer would not meet it. This check belongs to the Rigor (R) bucket, which evaluates whether an output maintains grade-level cognitive demand, and it sits beside two others: grade-level access for all students and student agency.